**A pairing session: giving Claude access to the web**

"I need Claude to look things up and then read the pages it finds," said the newer engineer. "Do I write a search function and a downloader?"

Her colleague said no. The Claude API has a web search tool for searching the web and a web fetch tool for retrieving page content, and both are server-side tools that run on Anthropic's infrastructure. Once their definitions are in the request, Claude handles the queries, the fetching and the processing of results. He typed the array:

```json
{
  "tools": [
    { "type": "web_search_20260318", "name": "web_search" },
    { "type": "web_fetch_20260318", "name": "web_fetch" }
  ]
}
```

She worried that raw results would crowd the context window. He explained dynamic filtering: on Claude 4.6 and later models, including Fable and Mythos, Claude writes code, runs it over the search results, and lets only the filtered results reach the context. Fewer tokens are spent and accuracy improves.

"Which beta header turns that on?"

"None. It is built into these tool versions and activates automatically."

Her last concern was stale pages. Web fetch has a cache, he said, and `web_fetch_20260309` and later versions, including the `web_fetch_20260318` they had just declared, accept `use_cache: false` to bypass it. She suggested setting it on every request. He advised against that, because the setting is meant for two situations only: the user asks for fresh content, or the page changes quickly.